Picture two failures in one Managed Agents deployment on Claude Platform on AWS. A new session that asks for a memory store is refused at the moment of creation, and a worker holding a Console-generated environment key gets nowhere against the AWS endpoint. Both symptoms trace back to the same choice, which is the self-hosted environment type. On this Anthropic-operated, AWS-billed service, self-hosted sessions have no memory store support and self-hosted workers need AWS-based credentials. Cloud environments still attach memory stores in the usual way.